Research preview is the label for Claude features that sit earlier in development than beta features do. A research preview gives you a first look at something Anthropic is exploring. Of the two pre-release labels that Claude uses, this is the one attached to features more likely to change significantly before they become generally available.